# Troubleshooting: surprises after running `/branch` in Claude Code

The `/branch` command in the Claude Code CLI copies the session's transcript up to that point and switches the running process to write to the copy. Most of the symptoms below trace back to that switch.

**Output from a background task is missing from the original session.**
Background subagents and background Bash commands that were in flight when you branched were not stopped. They keep running, and their output goes to the new branch. Look for it there.

**A phone or browser is showing the branch instead of the original.**
This is expected. A Remote Control connection stays connected through `/branch`, so a phone or browser attached to the session follows you into the branch and goes on receiving new messages there.

**Permission prompts returned in a forked session.**
Check how the copy was made. After `/branch`, grants given with "Allow for this session" carry over, because the branch runs in the same process. A fork into a separate process with `--fork-session` begins without those grants, and you re-approve them in the new process.

**The earlier conversation seems to be gone.**
It is unchanged on disk and still listed in the session picker, which `/resume` opens when run with no argument. The `/branch` confirmation printed two session IDs, the new branch and the original. Pass the original's ID to `/resume`, or use its name:

```text
/resume <original-name>
```